An engineering team that wants Claude's help with an incident at every stage, from first detection to the final write-up, can use a skill built for that purpose. It spans triage, communication, mitigation and a blameless postmortem. The skill is named incident-response. It ships in Anthropic's Engineering plugin, and its definition lives in the file `engineering/skills/incident-response/SKILL.md` in the anthropics/knowledge-work-plugins repository on GitHub.